The supplier-bid contract is a handoff contract in the claude-for-manufacturing plugin, kept in the anthropics/claude-plugins-official repository at `shared/contracts/supplier-bid.md`. A handoff contract defines the shape of data that one skill emits and another consumes. This one is at contract version 1 and covers two records: the supplier bid and the selection record. Each of the two is written whole at its own emit time.